**A web page that looks like the printed materials**

A business with printed cards and flyers may want an online presence in the same style, such as an HTML page with a hero section, a menu with prices, and location and hours. Claude handles this move from print to digital: it digitizes what exists, builds new content in the matching look, and can explain the steps for deployment on GitHub Pages or Netlify.